**The admin commands all point at `http://127.0.0.1:8400`, but my restored self-hosted Claude Managed Agents server lives in a Kubernetes cluster. What makes that address work?**

A port forward does. Set `$server` to the name of the server's Deployment, then forward port 8400 and leave that command running:

```bash
server=$(kubectl -n cma-server get deployment -l anthropic.com/role=server -o jsonpath='{.items[*].metadata.name}')
kubectl -n cma-server port-forward --address 127.0.0.1 svc/$server 8400:8400
```

Because the forward occupies that terminal, open a second one and point your client at the server there. The second terminal is the one to use for the remaining steps of the restore, such as redoing later changes and correcting environment keys with `cma-server-admin`.